**Q: How can an MCP client keep hearing from a server over time, instead of sending one request and getting one answer back?**

In the Model Context Protocol (MCP) specification version 2026-07-28, the client sends a `subscriptions/listen` request. That request opens a long-lived notification stream running from the server to the client. An ordinary request is a one-off exchange, but this stream stays open and continues to deliver notifications, such as a change to the server's tool list, until the client cancels it. It can also end earlier if the server tears it down, for example while shutting down, or if the underlying transport closes.